# A one-file plugin with an odd name after install

Luis, a freelance data analyst, built a tiny Claude Code plugin with one instruction file at the top level and no subfolders for it. After a client installed it from a marketplace, the instructions appeared under a name Luis didn't recognize.

His layout is supported. When a plugin has no `skills/` directory and no `skills` manifest key, Claude Code loads a `SKILL.md` at the plugin root as one skill, a set of instructions Claude can load when its description matches the task.

The strange name comes from a missing frontmatter field. Without `name`, a marketplace install names the skill after its cache directory rather than after the plugin. Luis fixes this by setting it:

```markdown
---
name: clean-data
description: Cleans CSV exports. Use when asked to tidy a dataset.
---
```